Reviewing a colleague's pull request, Tom wonders where a custom microphone for the Zoom Video SDK on Windows gets the object it sends audio through, and what happens to that object when the mic is torn down.

The `VirtualMic` class in the Zoom plugin's Send Raw Audio example, in Anthropic's knowledge-work-plugins repository, shows both ends. The SDK passes an `IZoomVideoSDKAudioSender*` into `onMicInitialize`, which stores it in the member `m_sender`. `onMicUninitialized` resets that member to `nullptr`:

```cpp
void VirtualMic::onMicInitialize(IZoomVideoSDKAudioSender* sender) {
    std::cout << "VirtualMic initialized" << std::endl;
    m_sender = sender;
}

void VirtualMic::onMicUninitialized() {
    std::cout << "VirtualMic uninitialized" << std::endl;
    m_sender = nullptr;
}
```

The reset connects to the send loop, whose condition is `while (m_sending && m_sender)`, so the loop does not continue once the pointer is null. The constructor also starts `m_sender` as `nullptr`.